A developer at a logistics company is sketching her first production agent and wants to know which pieces she has to define and where each setting belongs. Claude Managed Agents, Anthropic's suite of composable APIs for building and deploying production-grade agents, is built around three primary resources: agents, environments, and sessions.

The agent is a configuration. It holds a model, a prompt, a set of tools, and the guardrails around them, so her instructions and tool choices go there. The environment is the execution context the agent runs in: the sandbox container, its networking rules, and the packages pre-installed in it. Packages her code needs at startup belong there. An environment can be hosted on Anthropic's cloud or on infrastructure she controls. The third resource, the session, is a single run that pairs an agent with an environment.